Dmitri, a network engineer, knows that his company's developers all reach internal services through a handful of VPN exit addresses. He has to raise the Claude apps gateway's sign-in limits before launch day and was about to pick a large number by feel.

The gateway counts sign-ins per client IP address, under two `rate_limits` entries: `device_authorization` for sign-in starts and `device_verify` for code submissions. The `max` value of each can be calculated in three steps:

1. Divide the developers by the egress addresses they share.
2. Estimate how many of the developers on one address sign in within one `window_seconds` period, which is 10 minutes by default.
3. Double that number to cover retries and developers who sign in to both Claude Code and Claude Desktop.

Dmitri should raise `device_verify` only as far as this estimate needs, since it stops code guessing.